Devon owns a small bike shop and wants to know what next year's cash might look like. He has been working the numbers out on a calculator and typing the totals into cells, so one changed assumption means redoing everything.

Claude's file creation feature, which lets Claude build files directly, can produce an Excel model for him. Claude can develop a financial forecast with working formulas, create a budget tracker with automatic calculations, or analyze sales data.

Devon gives Claude his sales figures and asks, for example: "Build an Excel forecast for next year with working formulas, and add a budget tracker that calculates totals automatically." Claude returns the workbook for further edits. Naming Excel in the request makes clear which file format he wants.